**Adding HubSpot on the Claude's connectors tab**

The Claude's connectors tab is where an admin adds the HubSpot connector to Claude Tag. The steps are:

1. Open Organization settings > Claude Tag > Claude's connectors.
2. Click **Add** and select **HubSpot**.
3. Fill in the fields of the connect form.
4. Click **Connect**, which saves the connector.

The first credential added for a service from this tab turns on in every workspace and channel once saved, so any narrower reach should be looked into before the last step.